**Why does the model's generation belong in a Claude API cost profile? I thought upgrades were purely a quality matter.**

Moving a workload up to the current model in its tier is a cost lever too, so the profile flags any model that sits a generation or two behind. Claude API spend is judged as cost per completed task, not cost per token, and a model that finishes the job in fewer turns can be the cheaper option even with a higher sticker price.

Treat the flag as something to validate, since model choice is a tradeoff that changes what the model can do. Also check `effort` when you move: default effort differs by model, so an unset value can land a level higher or lower.